Consider a chat application on the Claude API that starts at `low` effort with thinking off and moves to `high` for one harder question. On a model that holds effort fixed while thinking is off, that switch is rejected with a 400 `invalid_request_error`, whose text says the effort cannot change. The application can stay at the original level by deleting the switch. If it needs different levels, it can use adaptive thinking: send `{"type": "adaptive"}` or omit `thinking`. Thinking off covers `"disabled"` and, on Claude Sonnet 5.5, `"between_tools"`. The feature that triggered the rejection is per-message effort.